**The `Host` header allow-list in the MCP Inspector**

The `Host` header allow-list runs ahead of every route in the MCP Inspector (v2) backend, including `GET /`. A request passes when its `Host` is one of these:

- a loopback name
- an IP literal
- the bind host
- a hostname from `ALLOWED_ORIGINS`
- an entry of `MCP_INSPECTOR_ALLOWED_HOSTS`

Any other value gets a `403`. The check keeps a DNS-rebinding page from loading the Inspector's page and reading the API token in it.